**How do I attach a workspace to a federation rule in the Claude API, check what's attached, and take one off again later?**

Three Organization endpoints handle a federation rule's workspaces:

```
POST   /v1/organizations/federation_rules/{federation_rule_id}/workspaces
GET    /v1/organizations/federation_rules/{federation_rule_id}/workspaces
DELETE /v1/organizations/federation_rules/{federation_rule_id}/workspaces/{workspace_id}
```

The `POST` is Add Federation Rule Workspace, the `GET` is List Federation Rule Workspaces, and the `DELETE` is Remove Federation Rule Workspace. Removal is the only one that needs the `workspace_id` in the path. All three require an OAuth access token with the `org:admin` scope, from `ant auth login --scope org:admin` or a workload identity federation rule, and none accepts an Admin API key.